**Comparing GET operations across four Zoom Phone API tags**

The Phone endpoint inventory in the partner-built Zoom plugin (anthropics/knowledge-work-plugins, `skills/rest-api/references/phone.md`) sorts operations into tags. Two of the tags compared here, Reports and Shared Line Appearance, consist only of GET operations. Recordings and Settings mix GET with other methods.

| Tag | GET path | Returns | Operation ID |
|---|---|---|---|
| Reports | `/phone/reports/call_charges` | Call charges usage | `GetCallChargesUsageReport` |
| Reports | `/phone/reports/fax_charges` | Fax charges usage | `Getfaxchargesusagereport` |
| Reports | `/phone/reports/sms_charges` | SMS/MMS charges usage | `GetSMSChargesUsageReport` |
| Reports | `/phone/reports/operationlogs` | Operation logs | `getPSOperationLogs` |
| Shared Line Appearance | `/phone/shared_line_appearances` | Shared line appearances | `listSharedLineAppearances` |
| Settings | `/phone/ported_numbers/orders` | Ported numbers | `listPortedNumbers` |
| Settings | `/phone/ported_numbers/orders/{orderId}` | Ported numbers details | `getPortedNumbersDetails` |
| Settings | `/phone/sip_groups` | SIP groups | `listSipGroups` |
| Settings | `/phone/sip_trunk/trunks` | BYOC SIP trunks | `listBYOCSIPTrunk` |
| Recordings | `/phone/recordings` | Call recordings | `getPhoneRecordings` |
| Recordings | `/phone/users/{userId}/recordings` | A user's recordings | `phoneUserRecordings` |
| Recordings | `/phone/call_logs/{id}/recordings` | A recording by call ID | `getPhoneRecordingsByCallIdOrCallLogId` |

The four report rows are the whole Reports tag, and the one Shared Line Appearance row is that tag's only operation. Shared Line Appearance is distinct from the Shared Line Group tag, whose 16 operations under `/phone/shared_line_groups` handle groups, members, phone numbers and policies.

Two further GET operations under Recordings are downloads, and they differ in both path and identifier. `GET /phone/recording/download/{fileId}` (`phoneDownloadRecordingFile`) takes a `fileId` and downloads the phone recording. `GET /phone/recording_transcript/download/{recordingId}` (`phoneDownloadRecordingTranscript`) takes a `recordingId` and downloads the transcript.